`rolling_mean` is a chartkit helper in the graphing skill of the claude-tag-data-viz plugin. It computes a trailing average, and the early points average whatever exists so far. The skill attaches a warning: a rolling average should not be centered on data that ends today. As with chartkit's other small data helpers, it is meant to be used only when it fits.

```python
import chartkit as ck
ck.rolling_mean(values, w)
```